**Messages API: statelessness**

The Messages API is Anthropic's interface for sending requests to Claude, and it is stateless. Claude cannot see the conversation history of prior turns. The job of supplying that history falls to the agent harness, meaning the software scaffolding around the model: the loop, tools, context management and guardrails. At each turn, the harness has to package the new context together with all past actions, the tool descriptions and the instructions for Claude.